During a virtual panel discussion, the producer keeps changing which guests are featured, and Nadia's audience page must move those guests to the large stage area each time.

The Zoom Video SDK for Web reports this through `video-spotlight-change`, an event that fires when the spotlight list changes. Its payload has one field, `spotlightList`, which is an array of objects, and each object contains a numeric `userId`. The entries carry only that identifier, so Nadia matches each `userId` against the participants she already tracks in order to find names for the stage captions.

```typescript
client.on('video-spotlight-change', (payload: {
  spotlightList: { userId: number }[];
}) => {});
```

Each time the event arrives, her handler reads `payload.spotlightList` and rebuilds the stage from the people it contains.